**Metaview's AI agents and Claude**

Metaview, a recruiting platform offered as a plugin in the Claude marketplace, has AI agents of its own. Its listing says that Claude can be used alongside those agents, and it states the aim as turning every conversation and signal into faster, better hiring decisions. That outcome is the listing's own claim about pairing Claude with Metaview's agents.